"Is it stuck or just slow?" The question reaches the developer of a music-licensing marketplace whenever a bulk Claude job is writing mood descriptions for new tracks, because the admin panel shows nothing but a spinner.

The numbers for a better panel are already on the batch object. In the Message Batches API, Claude Platform's asynchronous way to run many Messages API requests, a batch retrieved with the Anthropic Python SDK carries `request_counts`, a tally of progress and outcomes:

```python
batch = client.messages.batches.retrieve(message_batch.id)
print(f"In progress: {batch.request_counts.processing}")
print(f"Succeeded: {batch.request_counts.succeeded}")
print(f"Errored: {batch.request_counts.errored}")
```

While the script polls, `processing` tells staff how many requests are still being worked on. Once `batch.processing_status` is `"ended"`, the `succeeded` and `errored` figures give the panel a summary line without anyone opening individual results.